Priya drafts grant proposals in Claude chat and formats slides with Claude for Office. One morning her model picker shows a different model from the one she chose last week, and she wonders whether something broke.

Nothing broke. Her nonprofit is on a Claude Enterprise plan, and an admin changed the organization's default model. Setting or changing that default replaces the model currently selected in each member's picker. From then on, new conversations start on the chosen model in chat, Cowork, Claude Code, Claude for Office, Claude Design and Claude Science.

One caveat explains why a colleague may see something else in another product: some models aren't offered in every product. Where the admin's chosen model is unavailable, that product uses Anthropic's recommendation as its default.